Sometimes a clinic student asks for a document that none of the clinic's templates cover. Claude is then instructed to say so openly and to offer an attempt from general principles, heavily flagged because such a draft has not been tuned for the practice area or jurisdiction. Claude also points the student to the better route, which is asking the professor whether a template already exists. This fallback is written into the draft skill of the legal-clinic plugin in Anthropic's claude-for-legal repository.